**Q: What sorts of things can I put in a list of output requirements for Claude?**

Such a list is called quality guidelines: qualities that Claude's output should have. These guidelines control attributes like length, structure and content. For a prompt asking for a short story about a character who discovers a hidden talent, each kind looks like this:

- **Length constraint:** "keep under 1,000 words"
- **Structural requirement:** "include a clear action that reveals the character's talent"
- **Content specification:** "include at least one supporting character"

Each item describes the finished text rather than the procedure for producing it. If you also want to direct how Claude works toward the story, that calls for process steps, a separate list of specific steps for the model to follow.